**Q: I pasted a research question into an AI and got a bland, textbook reply. Should I just dump everything from my project in next time?**

Make a plan first. Claude Academy's AI Fluency for Scientists course (beta) advises that before you give an AI your work, you decide how you will collaborate with it and what data you feel comfortable sharing with it. The course also explains your bland reply: AIs tend to give generic answers unless they have context about your work. Its section "Give AI the context and goals it needs" shows what an AI needs to know to be helpful, and how to make that context persist between sessions so that the AI already knows your research, methods and goals.